`safe_replace(file_path, old_text, new_text)` is an example Python implementation of the `str_replace` command for the Claude API's text editor tool (`str_replace_based_edit_tool`). It reads the file as UTF-8, counts occurrences of the old text, and writes only when the count is one. Otherwise it returns an error string.

```python
def safe_replace(file_path, old_text, new_text):
    """Replace text only if there's exactly one match."""
    with open(file_path, "r", encoding="utf-8") as f:
        content = f.read()

    count = content.count(old_text)
    if count == 0:
        return "Error: No match found"
    elif count > 1:
        return f"Error: Found {count} matches"
    else:
        new_content = content.replace(old_text, new_text)
        # Write ? for invalid Unicode, since an error here would leave the file empty
        with open(file_path, "w", encoding="utf-8", errors="replace") as f:
            f.write(new_content)
        return "Successfully replaced text"
```